Noor and Felix volunteered to facilitate a new Model Context Protocol (MCP) discussion group on education tooling, and their proposal has been sponsored. Felix drafted a description of the group's scope in a shared online document, and neither of them knows where it should officially live or who is supposed to move things forward.

The next steps belong to them. Once an MCP interest group is sponsored, its Facilitators, who lead the group, organize it and submit a charter. The submission works the same way as it does for an MCP working group. The location is specific to interest groups, with the charter file placed under this directory:

```
docs/community/interest-groups/
```

Noor and Felix turn the draft into a charter file under that path and submit it. Afterwards they should keep the charter current.